Before letting his team add a new tool, the office manager of a small architecture studio wants to know whether anyone has confirmed who built it. A colleague has suggested Gabbiere, a plugin in the Claude marketplace, and he also wants to know where it is filed so he can find it again.

Both answers are on the Gabbiere listing. The developer tier shown is Verified. The marketplace explains the label this way: "Verified plugins come from developers whose identity Anthropic has verified." The developer in this case is GLP Labs, named under "Made by." The label, as defined there, concerns the identity of the developer.

As for where it sits, Gabbiere is listed in the category "Claude history." The manager can therefore note three details for his team: made by GLP Labs, Verified tier, "Claude history" category.